**Q: What's the Frontify thing I saw in the Claude marketplace?**

A: Frontify is a plugin listed in the Claude marketplace on claude.com. Its purpose is access to the brand guidelines, assets and creative templates that you keep in Frontify, and its tagline reads "Access your brand guidelines, assets and creative templates." The brand knowledge stays stored in Frontify, and the plugin makes it available in Claude. The listing puts it this way: "Your brand knowledge, stored in Frontify, travels wherever you're working in Claude." The marketplace page has an "Add to Claude" link and a list of the plugin's tools, such as `frontify_get_brand` and `frontify_display_templates`.